**Risk register: a watchOS 27 running coach that calls Claude**

Dependency under review: Claude for Foundation Models, the Swift package that lets Apple's Foundation Models framework use Claude as a server-side language model.

**R1. The integration is not yet stable.**
Apple Foundation Models support carries beta status on every Claude model. On the Claude API it is offered through the Messages API, in beta, for all models. Switching the coach to a different Claude model therefore does not move us out of beta. The package also targets an API introduced in the OS 27 betas, and APIs might change during the beta.
*Response:* keep all package calls in one module so that a change touches few files.

**R2. We cannot contribute our own fix upstream.**
External pull requests are not being accepted during the beta period. Bug reports are welcome, as issues on the `anthropics/ClaudeForFoundationModels` GitHub repository.
*Response:* file an issue for each defect and plan a workaround in our own code.

**R3. Caching cannot be tuned.**
The coach sends long, repeated training context. The package applies prompt caching on its own, so we write no code to get it. We also get no settings: the cache TTL (how long an entry lives) and the placement of cache breakpoints are both fixed from our point of view.
*Response:* drop the planned "cache tuning" task, and base no estimate on a TTL that we choose.

**R4. License terms.**
The package is released under Apache 2.0.
*Response:* record it in the dependency inventory and close this item.